If a computer use request to Claude Opus 5.6 or Claude Sonnet 5.6 is rejected on Claude Models on Google Cloud (Anthropic managed), look at the tool version. The feature works on the platform, but these two models refuse `computer_20251124`, and Claude Fable 5.2 and Claude Mythos 5.2 refuse it as well. With other models, which versions the platform takes hasn't been verified. For the four named here, the fix is to switch to `computer_toolset_20260801`.